**SOQL parent relationships (dot paths)**

A dot path in Salesforce's SOQL query language reaches a field on a parent record, and it can go up to 5 levels deep. The first part of the path is derived from the lookup field's name. For a standard lookup, the `Id` suffix is dropped, so `AccountId` yields `Account.Name`. For a custom lookup, `__c` is replaced with `__r`, so `Parent__c` yields `Parent__r.Name`. These rules are set out in the Salesforce REST API reference of Anthropic's claude-tag-plugins repository.

```
SELECT Account.Name FROM Opportunity
```